Resuming a subagent in Claude Code means addressing a message to it, by agent ID or by name. Claude does so through the `to` field of the `SendMessage` tool. You don't have to turn on agent teams for this to work. The one category that depends on that feature is structured team-protocol messages such as `shutdown_request` and `plan_approval_response`.